Some people open Claude and find no Cowork option, yet still want a scheduled morning brief, cited answers to legal questions, and connectors that send replies and close tickets. For them the route is a new conversation in Claude. The steps are identical to those of the Cowork legal question briefing workflow, which is built around the `/brief` skill from the Legal plugin.